Claude Sonnet 5.6 and Claude Haiku 5.5 share a 1M-token context window, 128K max output and a default effort of `medium`. Claude Sonnet 5.6 costs $2 / $10 per million tokens (input / output), has adaptive thinking always on, and has an Oct 2026 reliable knowledge cutoff. Claude Haiku 5.5 costs from $0.10 / $0.50 per million tokens, uses adaptive thinking, and has a Jun 2026 cutoff.